`sshHostSandboxUnavailable`, the Claude Desktop key that can refuse SSH Code sessions on hosts where the policy's sandbox can't start, should be set only after two updates. Devices come first: earlier Claude Desktop versions run sessions as under `warn`, and on Windows and Linux a profile containing the key can turn off their other settings. The configuration changelog gives the versions. Where a Claude apps gateway delivers the configuration, it needs updating too, because an older gateway doesn't start with the key.